Community choirs, chess clubs and yoga groups all rent rooms at one arts centre, and its app runs a separate agent session to draft each group's term schedule. The developer needs only one session's files at a time and assumes the SDK's beta client sends whatever headers are needed.

The Files API filters by Claude Managed Agents session through the `scope_id` parameter. That filter requires the `managed-agents-2026-04-01` beta header, which `client.beta.files` does not add, so the call must pass it through `betas`. In TypeScript:

```ts
for await (const f of client.beta.files.list({
  scope_id: session.id,
  betas: ["managed-agents-2026-04-01"],
})) {
  console.log(f.filename);
}
```

SDK versions matter as well. `scope_id` is typed only in `@anthropic-ai/sdk` >= 0.88.0 and in the Python `anthropic` package >= 0.92.0; older releases don't type it. The listing includes mounted inputs too, so check `downloadable` before downloading.